Tradeoff levers in `/claude-api cost-optimize`, the Claude API cost workflow, are budgets, effort, model choice and multi-model architectures, all of which exchange cost for intelligence. One that still needs an eval is not applied during the pass. It stays a proposal, the same treatment given to any lever whose measurement runs the user did not approve. Such a proposal carries two pieces of information: its expected savings and its published quality cost.